`anthropic::types::beta` contains the types for requests to beta Claude API features in the Anthropic Rust SDK, which is itself in beta. `BetaMessageParam` is one example. Using these types is the first of three steps. The second is naming the beta with `add_beta()` on the params builder, and the third is sending the request through `client.beta()`:

```rust
let question = BetaMessageParam::user("Hello, Claude");
let params = MessageCreateParams::builder()
    .model(Model::ClaudeOpus5_6)
    .max_tokens(1024)
    .messages([question])
    .add_beta(AnthropicBeta::ContextManagement2025_06_27)
    .build();
let message = client.beta().messages().create(params).await?;
```